**Can I use the sign-off in the `status` skill's client letter as is, whatever state my clinic is in?**

Not without checking. The client letter template in the `status` skill of Anthropic's legal-clinic plugin (anthropics/claude-for-legal) closes this way:

```markdown
[Student name]
Law Student, Certified Legal Intern
Under the supervision of [Supervising Attorney]
[Clinic name]
```

Alongside that template, the skill says to check your jurisdiction's student practice rule for required law-student sign-off language, since some jurisdictions require specific forms. Compare the block against your rule before the letter goes out.